Three Claude models are candidates for a chemistry tutor that rereads the same textbook chapter on every turn. The developer suspects a typo: rereading stored text costs $0.20 per million tokens (MTok) on all three, although their input prices are $8, $4 and $2.

The numbers are right. Reading a prompt prefix from the prompt cache, called a cache hit or refresh, is priced as a multiple of base input, and the multiple depends on the model:

- **0.025x:** Claude Fable 5.2, Claude Mythos 5.2, Claude Fable 5.1 and Claude Mythos 5.1.
- **0.05x:** Claude Opus 5.6, Claude Opus 5.5, Claude Sonnet 5.6 and Claude Sonnet 5.5.
- **0.1x**, the standard: all other Claude models.

So Claude Fable 5.2 gives $8 × 0.025, Claude Opus 5.6 gives $4 × 0.05, and Claude Sonnet 5 gives $2 × 0.1. Each comes to $0.20 / MTok.